A vulnerability review of a full repository has to take in code written by other people as well as the user's own. In Claude Code, one scan handles this scope: the architecture is mapped, each component is threat-modeled, research agents are spread across the code, and their findings are verified. The scan is the Scan Codebase option, part of the beta Claude Security plugin.